**Q: I wrote a paging loop for `GET /v1/organizations/federation_rules/{federation_rule_id}/workspaces`, but `next_page` comes back null on the very first call. Am I missing results?**

You already have the full set of explicit enablements. The Claude API's List Federation Rule Workspaces endpoint returns every workspace enablement in a single response, so `next_page` is always `null`. It accepts the `limit` and `page` query parameters, but neither changes what you get. You can drop the loop and read `data` from the one response.

If the list looks shorter than expected, paging is not the cause. The endpoint reports explicit per-workspace enablements only, so check `applies_to_all_workspaces` or a legacy single `workspace_id` on the rule itself.